**Q: Our second plant runs different shifts but uses the same terminology. Am I right that Claude for Manufacturing lets me list only what differs for it?**

That's correct. In the plugin's config profile, values in the top-level block are shared. Values in a `### Site:` block, such as timezone, shift pattern, production day start, vocabulary or capability, are overrides that win for that site only. A site inherits everything its block does not restate.

```markdown
### Site: Brantford

- **Timezone:** America/Toronto
- **Shift pattern:** two 12s - 06:00, 18:00
- **Production day starts:** 06:00
```

In the profile's example, Brantford has its own timezone, shift pattern and day boundary. It takes its vocabulary and capability from Fairview, the default site.